Buyers of a document-translation service keep asking how they can bound what the vendor charges to their Claude account. The developer has started sketching a usage counter of her own to reassure them.

Linked billing, part of the Claude Platform OAuth beta, already has a control for this. Each customer's spend cap for an app limits how much the app's developer can bill that customer per month. On the approval page, where a person links their organization, the cap appears under the name monthly spend limit, which is the wording customers will recognize.

The cap rules govern the person who links and also the customer's Admin and Billing members working in the Claude Console. They vary by app status: a cap of $50 USD or less is required in testing, in review, or when not approved, and a cap is optional once the app is live.